**`claude_directory_domain_added`**

`claude_directory_domain_added` is a Compliance API activity type found in `GET /v1/compliance/activities`. It records that an organization added a domain name it intends to prove it controls, and its `domain` string holds the name that was added. These domain names are separate from the organization's email domains. A shortened record:

```json
{
  "type": "claude_directory_domain_added",
  "domain": "example.com"
}
```